**Q: Our team runs Claude Code through Amazon Bedrock and nobody ever gets the install suggestion for our CLI's plugin. I figured telemetry had nothing to do with it?**

Telemetry matters here, because a session with Claude Code's analytics off never shows a plugin hint prompt. That prompt is the install dialog triggered when a CLI writes a `<claude-code-hint />` tag for an official-marketplace plugin. On a third-party provider such as Amazon Bedrock, the automatic telemetry opt-out applies, so those sessions don't prompt.

Analytics are also off in a session where one of these environment variables is set, for example:

- `DISABLE_TELEMETRY`
- `DO_NOT_TRACK`
- `CLAUDE_CODE_DISABLE_NONESSENTIAL_TRAFFIC`

A correct tag from your CLI doesn't change this outcome, so check the provider and these variables before debugging your emitter.